A junior developer at a telecom reseller is testing a shared-browsing prototype. She types the code from the customer's screen into the support view and gets a message that it cannot be found. The code on screen was taken from a record that her backend created before the customer's session began.

The failure matches a warning in the `zoom-cobrowse-sdk` skill, part of the Zoom plugin in Anthropic's knowledge-work-plugins repository. When its PIN rules for the Zoom Cobrowse SDK are ignored, the agent desk often fails with `Pincode is not found`, code `30308`. Those rules say that in customer/agent demos the only user-facing PIN is the one from the customer SDK event `pincode_updated`, and that provisional or debug PINs from backend pre-start records stay hidden from users. Her fix is to display the `pincode_updated` value as one clearly labeled PIN and use it for agent join.